Some warehouses store spend by date, and a single monthly row per claude.ai project doesn't fit such a table. For a Claude Enterprise report by project or project tag (beta), the Usage and Cost Analytics API can break as many as 31 days into rows for each individual day. Going finer than a day, or adding other dimensions, is governed by the limits on grouping by project or project tag. The parameter for daily rows is `time_bucket_width`, with the value `1d`.